**`task-notification` without a subkind versus `kind: "peer"` (TypeScript Agent SDK)**

A `task-notification` origin with no `subkind` is how background events, such as a finished task, appear in the TypeScript Agent SDK. `kind: "peer"` is a separate origin, used for messages from Claude Code's cross-session `SendMessage` tool. Those messages aren't task notifications, and they carry the peer origin fields, such as `from` and `verifiedPeerPid`. That sets them apart from messages sent with the server-side `send_message` tool of cloud sessions, which are delivered as task notifications.

```typescript
{ kind: "task-notification" }     // for example, a finished background task
{ kind: "peer", from: "unknown" } // for example, a one-way cross-machine message
```